**Q: If I start a task with Claude in a public channel and then go offline, can a coworker pick it up? And will Claude pay attention to people other than me?**

Yes to both. With Claude Tag, a thread in a public channel is open for other people to build on. A colleague who sees it can carry the task on while you are away. They can also add context that you did not have or correct a detail, and Claude reads every one of those replies.

A direct message cannot give you this, because the answer there stays with you. If there is a chance that someone else will need to contribute or take over, start the task in the public channel where that work happens.